**Zoom Meeting SDK JWT: which fields go in the payload?**

Six claims, as listed in the Meeting SDK authorization reference of the Zoom plugin in Anthropic's knowledge-work-plugins repository. `sdkKey` holds your SDK Key and `mn` holds the meeting number. `role` is 0 for a participant and 1 for a host. The other three are timestamps: `iat` is the issued-at time, `exp` is the expiration time, and `tokenExp` is the token expiration time. The plugin's example assembles the JWT (JSON Web Token) payload like this, reusing the `exp` value for `tokenExp`:

```javascript
const payload = {
  sdkKey: SDK_KEY,
  mn: meetingNumber,
  role: role,
  iat: iat,
  exp: exp,
  tokenExp: exp
};
```